The new accounting manager at a regional clinic chain wants a one-page cheat sheet for her staff showing what they can type to start a task with Claude. She asks how many shortcuts there are to learn.

There are five. Anthropic's Finance & Accounting plugin, built primarily for Cowork and also usable in Claude Code, provides these slash commands, each typed with a leading slash:

```
/journal-entry
/reconciliation
/income-statement
/variance-analysis
/sox-testing
```

They cover journal entry preparation, account reconciliation, income statement generation, variance (flux) analysis and SOX compliance testing, in that order. In the plugin's README examples, a command is followed by a subject and a period, as in `/reconciliation cash 2024-12`. Her sheet needs five rows and an example line for each.